The transport selection table in the best practices reference of Anthropic's mcp-builder skill (anthropics/skills repository) compares the two recommended MCP transports on four criteria. stdio, which communicates over standard input/output streams, is rated as local in deployment, single in clients, low in complexity and not real-time. Streamable HTTP, which communicates bidirectionally over HTTP, is rated as remote in deployment, multiple in clients, medium in complexity and real-time.